**`store.model_request_retention_days` set to `0`**

`store.model_request_retention_days` is a server setting in self-hosted Claude Managed Agents that affects the record kept of each model reply. These records hold IDs rather than conversation content and last 45 days by default. Setting the value to `0` stops the records and permanently deletes them from your database, usually within 2 hours of the last restart. Backups keep their copies. With the records gone, the server can't find the session behind a reply.